**Q: skill:// URIs in MCP: which part is the skill, and which part is the file?**

The MCP (Model Context Protocol) Skills Extension, defined in SEP-2640 (created 2026-04-23, Final), splits the URI `skill://<skill-path>/<file-path>` into two pieces.

`<skill-path>` locates the skill's directory within the server's skill namespace. It consists of one or more segments separated by `/`, so it can be a single segment such as `git-workflow` or nested to any depth, such as `acme/billing/refunds`.

`<file-path>` is the path of the file relative to the skill directory's root, also separated by `/`.

```
skill://pdf-processing/scripts/extract.py
skill://acme/billing/refunds/examples/email.md
```

In the first line, the skill path is `pdf-processing` and the file path is `scripts/extract.py`. In the second, they are `acme/billing/refunds` and `examples/email.md`.